Stream first, message second is the order that a Python client follows when it starts a turn in a Claude Managed Agents session, a beta feature. The user message is sent from within the `with` block that holds the stream, and a `for event in stream` loop then checks each `event.type`. The method that opens that block is `client.beta.sessions.events.stream`.

```python
message = {
    "type": "user.message",
    "content": [{"type": "text", "text": "Deploy main to staging."}],
}

with client.beta.sessions.events.stream(session_id) as stream:
    client.beta.sessions.events.send(session_id, events=[message])
    for event in stream:
        if event.type == "session.status_terminated":
            break
```